**Q: My understanding is that a small model plus an Opus advisor gives Opus accuracy at small-model prices. True?**

Not in the measured case. The Claude API advisor tool (beta `advisor-tool-2026-03-01`) lets a cheaper driver model consult a stronger one, and the Claude Cookbook cost optimization guide (August 9, 2026) tested it on a ten-claim insurance eval. An Opus advisor lifted a Haiku driver from 7/10 and 4/10 to 9/10 and 7/10, but cost per task rose from about $0.02 to $0.1266 and $0.0952. A Sonnet driver at low effort scored 8/10 twice with the advisor, no better than its 9/10 and 8/10 alone. Neither pairing reached the 10/10 bar, which Sonnet at medium effort held with no advisor at about $0.05 per task.